**Top-level `system` compared with a `"role": "system"` message**

The top-level `system` field of the Claude Messages API carries instructions that hold from the first turn of a conversation. The Ruby SDK spells it `system_`, while C# and Go spell it `System`. Its counterpart is the mid-conversation system message, an entry in `messages` with `"role": "system"` that only supported models accept and that follows a user turn. Neither one outranks the other: they have the same authority. What separates them is the point at which the instruction begins to apply, either at the start or partway through.